**I have a working Python function that classifies tickets with Claude. What changes so I can score it against labeled tickets?**

Add a parameter for the known answer, and return two more values. The evaluation version has the signature `classify_support_request(ticket_contents, actual_intent)`, where `actual_intent` is the correct label from the test case. After the function calls the Claude API, saves `usage = message.usage`, and parses `summary` and `intent` from the response, it ends like this:

```python
correct = actual_intent.strip() == intent.strip()
return summary, intent, correct, usage
```

Both labels are stripped of surrounding whitespace and then compared exactly. The boolean `correct` feeds your accuracy figure, and `usage`, the call's token counts, lets you calculate cost per classification.